# Decision guide: does this figure description give the item away?

In the `k12-check-for-understanding` skill (Anthropic's anthropics/k12-teacher-skills repository), each figure in a math check has a written description, so a student can work the item from text alone. The skill's output guidance sets limits on what that text may say. The questions below apply them to a draft.

**What is the one thing the item asks the student to do?**
Claude is told to name it before writing anything: count the parts, identify the coin, compare the two amounts. The description must leave that task for the student.

**Does the draft name the property the question asks for?**
If it states the count, the position, the identity or the comparison being asked about, it gives the item away. This holds whether or not the answer itself appears in the text, so searching the draft for the answer is not a sufficient test.

| Item | Leaves the work undone | Does the work |
|---|---|---|
| On a line split into fourths, which point is at 3/4? | "points A, B, C and D, one on each mark after 0" | "Point C is 3 jumps from 0" |
| What is this coin worth? | "a small silver coin with a ridged edge" | "a dime" |

In the second row, "a dime" states no value, yet it hands over the coin's identity.

**Is everything in the draft carried by the picture?**
A description may state only what is drawn. Comparisons need both things on the page, so beside a lone coin the phrase "one of the smaller coins in the jar" reports something that no reader can see and should be rewritten.